**`x-api-key` and the statuses tied to it**

The `x-api-key` header carries the Enterprise Admin API key on requests to the Claude Enterprise Plugins API. When the header is missing or the key is not recognized, the response is `401`. When the key lacks the scope that the endpoint requires, the response is `403`. `GET` endpoints accept `read:plugins`, `POST` and `DELETE` endpoints accept `write:plugins`, and some endpoints accept other scopes as well.